A solo attorney's client, a catering company, is owed money for three events. He has finished gathering the client's information and wants to send the debtor a letter insisting on payment, in a file that he can edit, with some guidance on what follows once it goes out.

The demand-draft tool in Claude's marketplace plugin Litigation Legal drafts a demand letter, with two conditions. It works from a completed intake, so the information gathering has to be finished first. Drafting is also gated on a privilege / FRE 408 / waiver / admission checklist, where FRE 408 is Federal Rule of Evidence 408. The tool provides the letter as a .docx output and supplies a post-send checklist. It also offers to create a matter, one of the things that the plugin manages in the litigation portfolio.